An agent running on Claude Opus 5.6 can be told the number of tokens available for its entire agentic loop. Teams arriving from Claude Opus 4.1, 4.5, 4.6, 4.7, or 4.8 are encouraged to try this as they tune their application. The feature that provides it is the task budget, which is in beta and depends on the header `task-budgets-2026-03-13`.